Combining two Claude models, with Haiku taking the role of sub-agent alongside Opus, is taught in a notebook in anthropics/claude-cookbooks. Its file path is `multimodal/using_sub_agents.ipynb`, although the README lists it under Advanced Techniques and not under Multimodal Capabilities. In the Claude Cookbooks table of recipes, this entry carries the title Sub-agents.